**How should I parse `list_cost.amount`? I was about to treat it as a decimal dollar value.**

That would overstate the cost a hundredfold. In a Claude Managed Agents (beta) session, `usage.list_cost` gives a whole number of cents, encoded as a string, together with a currency code:

```json
"list_cost": {
  "amount": "187",
  "currency": "USD"
}
```

This example means $1.87. Convert the string to an integer and handle it as cents, dividing by 100 when you display dollars. The figure itself is the session's cumulative consumption priced at public list rates, so it covers the session as a whole up to that point and not just the most recent turn.